The `approve_each_round` flag in `_state.json` stores a choice made when the plan for an eval hill-climbing loop is approved: who gates changes to the Claude-powered app. In the default mode, each round's change is applied and the app's owner reviews the result afterward. In the alternative mode, the owner sees each round's diff and answers yes or no before it runs. The default looks like this in the file:

```json
"approve_each_round": false
```